**What makes life sciences a hard field for AI, according to Anthropic's Benchling case study?**

The case study, which covers how the biotech R&D platform Benchling uses Claude in Amazon Bedrock, calls building effective AI in life sciences uniquely challenging and gives three reasons. The first is the data: biological data is fragmented, highly specialized and complex. The second is the work itself, since scientific workflows are nuanced and often opaque to machines. The third is intellectual property, where the case study says concerns "loom large."